**Honestly, I'd rather not maintain wrapper scripts and a sandbox for long-running agents. Is there a version where someone else runs all that?**

The README of anthropics/cwc-long-running-agents names Claude Managed Agents for this. It appears in the README's table of next-layer patterns as the "Hosted runtime" option, in which Anthropic hosts the loop, the sandbox and the scheduling so you don't run any of it yourself. The repository's custom-harness path works differently: you combine its hooks and evaluator subagent with a loop you write. Those files are described as example ingredients from a Code with Claude 2026 event demo, not a turnkey harness, and they are not maintained.